**Q: What can I do from inside Claude once the Superhuman Mail plugin is added?**

The plugin's Claude marketplace listing names a range of email and calendar actions that are available from Claude. For mail, you can search your inboxes, draft replies, send email and check Read Statuses, which answer questions such as who hasn't opened an invite yet. For scheduling, you can search your calendars and schedule events.

Superhuman Mail also lets you get reminders to follow up, add reusable Snippets and comment on emails with your team. The listing places these actions within workflows across Gmail, Outlook and Google Calendar, and adds that you can manage multiple Gmail and Outlook accounts.